**I'm writing my first Claude Code plugin. Beyond the name, what descriptive info should I bother putting in plugin.json, and why?**

The manifest reference in the plugin-structure skill, which ships in the plugin-dev plugin of anthropics/claude-plugins-official, recommends five metadata practices for `plugin.json`, the plugin's manifest file, and gives a reason for each. Always include a version, because it lets you track changes and updates. Write a clear description so that users understand what the plugin is for. Provide contact information, which enables user support. Link to documentation, since that reduces the support burden. Finally, choose a license that matches the goals of your project.

In the manifest, `version`, `description` and `license` carry three of these. An email address can go in `author`, and `homepage` can hold the documentation link.